The working group that covers an area of the Model Context Protocol (MCP) is where a protocol idea is first raised, either in the group's channel or at a meeting. The later pull request for the Specification Enhancement Proposal (SEP) must link to that discussion. Some areas belong to an interest group. In that case the interest group can start a working group through the forming-a-group process, and the working group created this way sponsors the SEP.